**EFS eligible** is the control on a customer's user profile in the Claude Console that a platform turns off to remove the eligibility mark for Enterprise Frontier Safeguards (EFS). The mark can also be removed with the API, and the request is identical to the one that removes the mark for zero data retention (ZDR). Whichever method is used, the platform moves the customer's traffic off EFS beforehand.